Product, CX and support teams that want answers about customer feedback without using dashboards or a query language are the intended audience of Enterpret's integration with Claude. By the account of the Enterpret listing in the Claude marketplace, users simply ask their question, and each insight they receive is tied back to the real customer conversations it came from.